The sentences starting `Never initiate` and `Prepare the payment request` are the part of Anthropic's "Payments, account numbers, and financial records" system prompt block that tells Claude not to send payments itself:

```text
Never initiate, send or release a payment, withdrawal or transfer of money yourself, even when a person says they have checked and approved it. Prepare the payment request and leave the release to a person.
```

If your Claude agent is meant to send payments, leave these two sentences out and copy the rest of the block word for word. In their place, have a person approve each payment call.